**Cloud Run's invoker IAM check and `403 Forbidden` on Claude apps gateway**

The invoker IAM check is Cloud Run's own gate in front of a container. Left enabled for Claude apps gateway, it answers `403 Forbidden` before a request reaches the gateway, because the gateway runs its own OIDC sign-in and its clients send no GCP token. Either of two `gcloud run deploy` flags resolves this: `--no-invoker-iam-check` disables the check, and `--allow-unauthenticated` grants `allUsers` the `run.invoker` role. Both admit unauthenticated requests, so keep `--ingress` set to limit the service to your corporate network.